**Q: A colleague says she already prepared our project for Claude Models on Google Cloud (Anthropic managed), but she isn't sure she switched everything on. How can I verify it from the command line?**

List the enabled services for the project, putting your real project ID in place of `my-project-id`:

```bash
gcloud services list --enabled --project=my-project-id
```

Look through the output for these two names:

- `claude.googleapis.com`
- `anthropic-managed-claude.cloudpartnerservices.goog`

Both should appear, because every project that calls Claude Models on Google Cloud (Anthropic managed) needs the pair. Should either name be absent, turn it on with `gcloud services enable`, from the Claude page in the Google Cloud console, or from **APIs & Services**.